**Q: My Zoom RTMS webhook handler awaits its processing and then returns 200. That's the right order, isn't it?**

No, the order should be reversed. The RTMS troubleshooting guide in the partner-built Zoom Plugin for Claude marks awaiting heavy processing before the response as wrong, because Zoom retries the webhook while it waits. Respond 200 immediately, then do the work asynchronously:

```javascript
// CORRECT
app.post('/webhook', (req, res) => {
  res.status(200).send();  // FIRST!
  
  // Then process asynchronously
  setImmediate(() => {
    handleRTMSEvent(req.body);
  });
});

// WRONG
app.post('/webhook', async (req, res) => {
  await heavyProcessing(req.body);  // Zoom retries while waiting!
  res.status(200).send();
});
```

In the correct version, `res.status(200).send()` runs before any processing, and `setImmediate` defers the call to `handleRTMSEvent(req.body)`.